**Your workspace spend limits don't restrain customer-paid usage**

Setting a spend limit on your organization or on one of its workspaces has no effect on Claude API requests that a customer pays for. The customer's own controls cover that spending: a monthly spend cap they can set for your app, plus their organization's monthly spend limit. This division holds for requests billed to a customer through Linked billing, which is in beta and operates through a Claude Platform OAuth app.